**Q: I thought `login.microsoftonline.com` only mattered for the Claude add-in in Outlook. We're deploying just Excel and PowerPoint through Microsoft Foundry. Can we skip it?**

Not in your setup. The Outlook-only rule applies to Claude for M365 deployments with Claude account sign-in and the Anthropic API (1P), where that domain is used to obtain the Microsoft Graph token. Your Foundry deployment is third-party (3P), a category that also includes Amazon Bedrock, Vertex AI, and LLM gateways. There `login.microsoftonline.com` is always required: it handles Microsoft Entra ID sign-in via Nested App Auth, reads admin config, and issues tokens.

The domain tied to Outlook in both configurations is `graph.microsoft.com`, the Microsoft Graph mailbox and calendar API. Add it if you roll out Claude for Outlook later.